Each script at a weather-alert service writes its owner's name to a log, so the team can later work out who spent which Claude tokens. Half the scripts forgot to do it.

The Usage and Cost Analytics API (beta) already records attribution in the `actor` dimension. Grouped by `actor`, each row holds an object whose `type` tells the kind: a user, a service account, a federated cloud identity, or the API key itself when none of the others is behind the request. A federated cloud identity is an AWS or Google Cloud principal, seen by organizations that access Claude through their cloud platform. In the Python SDK:

```python
import anthropic

client = anthropic.Anthropic()

rows = client.beta.organization.analytics.usage.list(
    starting_at="2026-09-01T00:00:00Z",
    ending_at="2026-10-01T00:00:00Z",
    group_by=["actor"],
)

for row in rows:
    print(f"{row.group.actor}: {row.usage.total_tokens}")
```

Usage that can't be tied to any identity arrives with `actor: null`.